**What parts of a PayPal business does the Claude connector reach? I'd like the overall map before I dig into individual tools.**

Eight areas show up in the tools listed for the PayPal MCP server in the Claude marketplace: products, disputes, invoices, orders, refunds, transactions, shipment tracking and subscriptions. One tool from each area shows the naming pattern:

- Products: `create_product`
- Disputes: `list_disputes`
- Invoices: `send_invoice`
- Orders: `pay_order`
- Refunds: `create_refund`
- Transactions: `list_transaction`
- Shipment tracking: `get_shipment_tracking`
- Subscriptions: `create_subscription`

Invoices have the most listed tools, with seven, while transactions have a single one.